A lock in Claude for Government Config, set by choosing **Must use this value** on a setting, suspends the values beneath it without erasing them. Any value that a lower level had previously set is ignored for as long as the lock is in place. If the lock is later removed, that earlier lower-level value comes back into effect.